**I switched an EFS workspace from one S3 bucket to another in a single request. Can I delete the old bucket and revoke Anthropic's access now?**

Keep both the old bucket and Anthropic's access to it. In Enterprise Frontier Safeguards (EFS, in beta), moving a workspace to a different customer-owned bucket doesn't take effect right away, and neither does moving it off EFS.

After a move between two Amazon S3 buckets made in one Claude Console save or one Admin API request, new Sealed Safety Data can continue to reach the old bucket for a while. Such a move doesn't by itself send new data to Anthropic-managed storage.